Jin keeps many skills in one repository that doubles as a Claude Code plugin marketplace. He wants one listing to offer only two of them, and had been planning to copy those folders somewhere else.

The marketplace entry, the plugin's listing in the marketplace, can do the selecting. When an entry whose `source` is the marketplace root lists specific `skills` subdirectories, only those subdirectories load, and the plugin's default `skills/` directory isn't scanned. Jin names the two skill subdirectories in the entry's `skills` field, and the others stay out.

The key of the same name in the plugin's `plugin.json` manifest behaves differently. There, `skills` adds to the default `skills/` directory, so this line brings in extra skills while the default ones still load:

```json
"skills": ["./extra-skills/"]
```